`experimental` is an object in a Claude Code plugin manifest (`plugin.json`) that holds `themes`, `monitors` and `evals`, whose manifest shape may still change. `experimental.themes` takes a path or array of paths to theme files or directories and replaces the default `themes/` scan. A top-level `themes` or `monitors` key still loads, but `claude plugin validate` warns about it.

```json
{
  "name": "deploy-tools",
  "experimental": {
    "themes": "./themes/",
    "monitors": "./config/monitors.json"
  }
}
```